**`claudeCodeProcessWrapperEnabled` in Claude Desktop on 3P**

`claudeCodeProcessWrapperEnabled` ("Use Claude Code's corporate launcher") is a boolean key for Claude Desktop on 3P (third-party deployments), available since 2.7032.0. It starts Claude Code through the launcher that `processWrapper` names in Claude Code's managed settings. The launcher comes from the device's managed settings, not from server-managed settings. For SSH to Linux or macOS, the host's managed-settings files are used. The launcher is not used for sessions on a Windows device or in WSL, nor for tasks, connection tests or title generation.